**Q: Our team sends Claude Code traffic through an LLM proxy that rewrites requests and sometimes routes them to a non-Claude model. As long as we update Claude Code, auto mode should keep working after February 16, 2027, shouldn't it?**

No, updating Claude Code isn't enough with that setup. Anthropic's December 18, 2026 notice says that anyone using an LLM gateway or proxy must make sure it passes requests and responses through unchanged and routes them to a Claude model in order to keep auto mode. Your proxy currently fails both conditions. Starting February 16, 2027, auto mode will require server-side safety checks, so change the proxy's configuration before then or you may lose access to auto mode.